**Q: We sometimes have guest accounts in our Slack channels. Is there something in Claude Tag that covers how Claude acts while they're around?**

There is a setting for that, called `guest_policy`. It governs what Claude does in a channel while a Slack guest is in it, and it has three options: `allow`, `channel_only` and `restrict`. If more than one settings level sets it, such as the organization's Slack defaults and the workspace, the nearest level that sets it decides. You can read the value with the `anthropic_beta_claude_tag_slack_workspaces` data source in the Anthropic Terraform provider (public beta), where it appears as `settings.guest_policy`, and `sources.guest_policy` names the level it comes from.